**Choosing a Bedrock service tier in Claude Code**

Someone running Claude Code on Bedrock can pick among the `priority`, `flex` and `default` service tiers. The selection travels in a header called `X-Amzn-Bedrock-Service-Tier`. Support for this choice shipped on April 28, 2026 in version 2.1.122, which introduced an environment variable for it, `ANTHROPIC_BEDROCK_SERVICE_TIER`:

```
ANTHROPIC_BEDROCK_SERVICE_TIER=priority
```